**Q: Skills, vaults, files on the Claude API: CLI or SDK?**

Use the CLI. Those three resource types sit in the control plane next to agents and environments, and the control plane is the part you manage with Anthropic's `ant` tool. What they share is cadence: you touch them once per deploy or ad hoc, from a CI job or a terminal, and not on every task that your product runs. Typical calls are `list`, `retrieve` and `archive`, along with the `--debug` flag. Sessions and events form the other group, the data plane, and those calls live in application code through an SDK. Both tools hit the same API, so the placement is a convention and an SDK call on these resources also works.